**Briefing: financial returns from AI agents, as reported in the 2026 State of AI Agents Report**

*Returns to date.* In the survey behind the 2026 State of AI Agents Report on claude.com, 80% of organizations agreed that their investment in AI agents had already delivered measurable financial impact. Another 14% were neutral and 6% disagreed. Agreement was highest among mid-market companies (83%), then enterprises (79%), then startups and small and medium-sized businesses, or SMBs (72%).

*Returns expected.* Confidence about the future ran higher. Overall, 88% expected their agent investment to deliver measurable financial impact in the future. On this question enterprises led at 93%, with mid-market companies at 87% and startups and SMBs at 79%. The report concluded that organizations had moved past the proof-of-concept phase and that the conversation had shifted from "should we invest?" to "how do we scale what's working?"

*The form the gains were expected to take.* Asked which measurable outcomes they expected from AI agents over the next 12 months, respondents most often named increased efficiency or faster task completion (44%). Higher quality or accuracy of outputs came next at 37%, followed by improved customer satisfaction at 35%, improved employee productivity or capacity at 34%, and cost savings at 32%.

*The report's recommendation on use cases.* The report advises organizations to give priority to two kinds of use case: those where agents amplify expert judgment, such as data analysis, and those where agents eliminate low-value work, such as process automation. It advises against simply digitizing existing manual processes.